**Experienced with Claude Managed Agents but new to `multiagent_20261001`. I want subagents only, with no workflows and no advisor. What do I actually have to write?**

Just turn off `workflows`. This type has three optional members, each set to `{type: "enabled"}` or `{type: "disabled"}`. Both `workflows` and `subagents` default to enabled, and `advisor` defaults to disabled, so this CreateAgent fragment gives you subagents alone:

```json
"multiagent": {
  "type": "multiagent_20261001",
  "workflows": { "type": "disabled" }
}
```

Should you enable `advisor` later, it requires a `model`. Check the type on agents you built earlier as well, because an existing agent can carry the older `coordinator` type instead. Managed Agents remains in beta under the `managed-agents-2026-04-01` header.